The `OrganizationId` parameter identifies the Anthropic organization for an Enterprise Frontier Safeguards (EFS) S3 storage stack. It is not the AWS Organizations id. The CloudFormation template accepts 1 to 128 characters drawn from lower-case letters, digits, ".", "_" and "-", with a letter or digit at each end:

```yaml
AllowedPattern: "^[a-z0-9]([a-z0-9._-]{0,126}[a-z0-9])?$"
```

The stack's IAM roles demand an external id made from this value on every assume-role call. A wrong value therefore leaves Anthropic unable to use the roles.